**Incident Write-Up: A Display Name Ended Up in the Model Field**

*What happened.* A deployment script for a Claude API service built its model ID from a release ticket that read "switch to Opus 4.8". The script lowercased the text and added a prefix, producing `claude-opus-4.8`. That string is not a model ID, and the requests failed with API errors.

*Cause.* Claude model IDs replace the dot in a version number with a hyphen, so Opus 4.8 is `claude-opus-4-8`. The deeper fault was assembling the ID at all. IDs should be copied exactly from the model catalog and never guessed or constructed.

*Fix.* The string-building step was replaced with a fixed table:

| Ticket wording | ID |
|---|---|
| Opus 4.6 | `claude-opus-4-6` |
| Opus 4.7 | `claude-opus-4-7` |
| Opus 4.8 | `claude-opus-4-8` |
| Opus 5 | `claude-opus-5` |
| Opus 5.5 | `claude-opus-5-5` |
| Opus 5.6 | `claude-opus-5-6` |

*Findings during the repair.* Opus 5, 5.5 and 5.6 are three separate models with three IDs, so "Opus 5" on a ticket gets its own row and is not shorthand for the newest of them. Opus 4.1 and Opus 4 (also written 4.0) have no row because both are retired; a ticket naming either one is sent back with `claude-opus-5-6` as the suggested replacement.

*Follow-up.* Some tickets give a family with no version. The team recorded that plain "opus" means Claude Opus 5.6, `claude-opus-5-6`, and plain "sonnet" means Claude Sonnet 5.6, `claude-sonnet-5-6`. Those are the same IDs that "opus 5.6" and "sonnet 5.6" produce when the number is written out.